**What happens if my task description and rubric disagree?**

I reused an old rubric by accident. The description asks for a slide deck, while the rubric requires everything in a single .xlsx file. How will Claude Managed Agents report that?

**Answer:** A contradiction between the description and the rubric is a case for the `failed` result. In the Managed Agents beta, the grader checks deliverables against your rubric, and `span.outcome_evaluation_end` returns `result` set to `failed` when the rubric does not apply to those deliverables. The session then transitions to `idle`. Compare `needs_revision`, where the agent starts a new iteration cycle. After a `failed` result, bring the description and rubric into agreement and send a new `user.define_outcome` event.